**`tool_result` blocks for parallel Claude tool calls: one user message**

`tool_result` blocks report tool output to the Claude API. When a response from `claude-opus-5-6` contains several `tool_use` blocks, each call gets its own `tool_result`, linked through `tool_use_id`. All of those blocks must travel together as the content of a single user message. Three calls, for instance, produce three result blocks in one message. In this Anthropic Python SDK code, `tool_results` is the list with one block per call and `messages` is the conversation history.

```python
messages.append({"role": "assistant", "content": response.content})
messages.append({"role": "user", "content": tool_results})
```